Sapna Chatterjee, a product marketer, has used two Claude accounts on her work email for months: the company's Enterprise workspace, and a personal Max account from before that existed. When notice came that her personal account would close, she assumed that already belonging to the organization ruled out moving anything.

It does not. In a Claude Enterprise domain claim, where the company takes over personal accounts on its email domain, someone who holds both a personal account and an existing Enterprise account can still pick "Bring what you can." She opens the banner "Choose what happens to your personal data," which shows in her personal account and in her organization, and clicks "See options." The choice requires a seat in the organization and is unavailable if the organization has HIPAA readiness or customer-managed encryption keys (CMEK) turned on. The move is permanent.